Rafael builds internal tools at a media company. His collector expects a bearer token on everything plus one extra header, which his team invented, on metrics. He has been pasting the token into both variables for fear that one overwrites the other.

Headers in Claude Code's OpenTelemetry configuration are merged. A per-signal headers variable such as `OTEL_EXPORTER_OTLP_METRICS_HEADERS` is combined with the generic `OTEL_EXPORTER_OTLP_HEADERS` for that signal:

```bash
export OTEL_EXPORTER_OTLP_HEADERS="Authorization=Bearer your-token"
export OTEL_EXPORTER_OTLP_METRICS_HEADERS="X-Team=video"
```

Metrics carry both headers here. Per-signal endpoint and protocol variables behave differently, since they replace the generic value for their signal.

Managed settings can override Rafael's arrangement. If an administrator sets `OTEL_EXPORTER_OTLP_HEADERS` there, Claude Code v2.1.217 or later removes his per-signal headers variables at startup, along with any endpoint variables he set.